`max_tokens` can appear in two places on a Messages API request that uses the Claude API's beta advisor tool. At the top level it bounds the executor model's output and has no effect on the advisor sub-inference. On the advisor tool definition it caps what the advisor model writes. A task budget applied to the executor is likewise separate: advisor tokens do not draw from it. In Managed Agents, the advisor has no `max_tokens` option.